Analytics Chat, the Claude Enterprise feature for plain-language questions about an organization's usage, keeps the context of a conversation when the user asks follow-up questions. According to Anthropic, this lets the user drill in without starting over. Someone who first asks about spend can continue with a narrower question, and Claude takes it in the context of the earlier exchange.